`anthropic.MessageNewParams`, the request struct passed to `client.Messages.New` in the Anthropic Go SDK, has a `Thinking` field that enables Claude's internal reasoning. With thinking active, the Claude API response holds `ThinkingBlock` content, which carries the reasoning, ahead of the final `TextBlock`, which carries the answer. This request uses adaptive mode, where Claude decides when and how much to think:

```go
adaptive := anthropic.ThinkingConfigAdaptiveParam{Display: anthropic.ThinkingConfigAdaptiveDisplaySummarized}
params := anthropic.MessageNewParams{
    Model:     "claude-opus-5-6",
    MaxTokens: 16000,
    Thinking:  anthropic.ThinkingConfigParamUnion{OfAdaptive: &adaptive},
    Messages: []anthropic.MessageParam{
        anthropic.NewUserMessage(anthropic.NewTextBlock("Is 221 a prime number?")),
    },
}
```

On Claude Opus 5.6, thinking is always on, so it also runs when the field is unset.